An average that keeps sinking puzzles a developer at a land-surveying firm. Her report for the firm's Claude Enterprise organization divides people helped by approvals of tool requests, and several approvals seem to have helped nobody.

The report reads the Activity Feed, the Compliance API's record of events. There, `admin_connector_request_resolved` carries a `decision` and a `resolved_count`, the number of waiting members that the decision answered. Removing a block on connector requests, on its own, records `decision` `approved` with `resolved_count` `0`. Nothing in the activity says that a block was set or removed, so that pair of values is her only hint.

She should set those rows aside before averaging. For today's blocks, she can call `GET /v1/organizations/connector_request_blocks` in the Connectors API, which is in beta for Claude Enterprise, needs the header `anthropic-beta: ce-connectors-2026-09-16`, and isn't available with HIPAA readiness enabled.